A freelance translator keeps a dozen conversations with Claude in one personal project, some of them rough drafts full of false starts. He has heard that conversations can now be sent to other people, and he wonders whether his drafts have become visible to anyone without his doing anything.

They have not. According to the Claude changelog entry of November 13, 2026, which introduced sharing project threads by link as a beta on Pro and Max plans, "A thread stays private until you share it." A thread is one of those conversations in his personal project. It is readable by others only after he, as its owner, shares it by link. Until he takes that step for a thread, it remains private.